**My customers are businesses, not individuals. Is a Claude "user" profile the wrong tool?** The name makes me think it's strictly one human per record.

**Answer:** The name is narrower than the feature. On Claude Platform, a user profile can stand for a person or for a company. The problem it solves is the same in both cases: when end customers use Claude through your product or platform, their requests arrive at Anthropic under your organization, not under theirs. A user profile lets Anthropic tell one customer's requests apart from your own requests and from those of your other customers. A business client is therefore a perfectly valid subject for a user profile.